**Moving between surfaces in Claude Cowork**

Claude Cowork in the cloud, where Claude's work runs on Anthropic's servers, supports moving a session between surfaces such as desktop, web, and mobile in three steps:

1. Start a task on any surface.
2. Open that same session on another surface to check progress, answer Claude's questions, or redirect the work.
3. Collect the finished output wherever you are.

Web and mobile need Pro, Max, Ultra, Team (beta), or Enterprise with an owner's enablement.